To have the first real request of a session find the prompt already cached, a Claude Platform developer can send an earlier request at session start, for instance while the user is still typing. That request produces no output; it only processes the prompt and stores it in the prompt cache. It needs an explicit cache breakpoint together with the following:

```
max_tokens: 0
```

Anthropic recommends this latency-reducing technique and calls it pre-warming the cache.